Turning a plain-language description into a working mobile app takes several kinds of work: production-ready front-end code in React Native/Expo, a backend with APIs, databases, and authentication, coordination of code across many files, and tool-based workflows optimized for mobile interaction. In the Vibecode app, Anthropic's case study reports, all of this is handled by Claude Code, which Vibecode runs programmatically behind its interface as the complete app-building engine.